**Worked example: a header audit during an `anthropic` Python SDK 1.x upgrade**

A developer is moving the `app/` directory from the 0.x SDK to 1.x and searches it for custom HTTP headers. The search covers `default_headers`, `extra_headers` and `with_options(default_headers=...)`, plus any setting of the `ANTHROPIC_CUSTOM_HEADERS` environment variable. Version 1.x merges these four inputs with names compared case-insensitively, so the question for each hit is whether that comparison changes what gets sent.

The first hit defines a single header with a string value:

```python
default_headers = {"X-Client-Name": "reports"}
```

Nothing changes here, which is the usual result of this audit.

The second hit uses `omit`, the SDK's way of removing a header, under the name `x-client-name`. The casing differs from `X-Client-Name`, yet 1.x treats them as the same name and the header is removed. The developer wanted that removal, so this line also stays.

With no header edits required, the developer runs the closing checks:

```bash
python -m compileall -q app/
python -c "import anthropic, httpx2; print(anthropic.__version__)"
```

The first command has to pass for the upgrade to count as verified. The second, run where 1.x is installed, imports the SDK together with `httpx2`, its HTTP dependency, and prints the SDK version. The project has `mypy` configured, so the developer runs that as well: on 1.x almost any overlooked call site elsewhere in `app/` is reported as a type error.